**Tracing a settings change after nightly jobs stopped signing in**

Kwame's nightly data jobs suddenly fail to authenticate with Anthropic, and he suspects that someone edited the settings of the identity provider those jobs rely on. He has been asking colleagues one by one.

The Claude API's compliance activities feed answers faster. An edit to an OIDC federation issuer, the registered external identity provider, is logged as `platform_federation_issuer_updated`:

```
GET /v1/compliance/activities?activity_types[]=platform_federation_issuer_updated
```

`federation_issuer_id` holds the updated issuer's tagged ID. The optional `updates` array lists the changes, each with `type`, `current_value` and `previous_value`. The `type` names the field that changed, one of `ca_cert_pem_sha256`, `check_jti`, `discovery_base`, `issuer_url`, `jwks_keys_sha256`, `jwks_polling_disabled_at`, `jwks_source`, `jwks_url`, `max_jwt_lifetime_seconds`, `name` or `unspecified`.

If Kwame finds an entry whose `type` is `jwks_url`, its `previous_value` gives the old address and `current_value` gives the new one. Because `updates` is optional, his script should handle activities that omit it.